A Terraform plan, apply or destroy may halt on a resource such as `anthropic_service_account` or `anthropic_federation_rule` while leaving it recorded in state. In the beta `anthropics/anthropic` provider on the Claude API, that error is no proof that the resource is gone. It occurs when the login or federation profile in use can't see service account or federation resources, which is the case for any such profile that lacks `org:admin`.